**Won't the middleware move my message thread over to the fallback model?**

*I figured that when it changes the model after a refusal, the thread just follows along.*

It doesn't. A message thread on the Claude API keeps a single model. The client-side refusal fallback middleware (beta) in the Claude SDKs changes `model` for the retry and leaves `thread` as it was. When the refused request was a continue request, the retry names a different model from the thread's and fails with `thread_fingerprint_mismatch`.

The remedy is to send requests without `thread` wherever you rely on the middleware. If you use the SDK's tool runner, it uses a thread by default, so turn the thread off there too.